**A tunnel token after archival**

The token of an MCP tunnel stops being valid when that tunnel is archived through the Claude API. Invalidation of the token is one effect of an irreversible operation, so there is no un-archiving to fall back on. The endpoint responsible is Archive Tunnel, `POST /v1/tunnels/{tunnel_id}/archive`, part of the research-preview Tunnels API. That API needs `anthropic-beta: mcp-tunnels-2026-06-22` and can change with no deprecation period.